Which model ID answers someone who says "mythos preview" on the Claude API? The answer is `claude-mythos-5-2`, Claude Mythos 5.2, because it succeeds the deprecated `claude-mythos-preview`, a model with no announced retirement date yet. One condition applies to the move: Claude Mythos 5.2 is limited to verified organizations. A team without that verification should choose Claude Fable 5.2, `claude-fable-5-2`.